**`setting_name` in the security posture response**

In Claude's Compliance API, `GET /v1/compliance/organizations/{organization_id}/security_posture` returns a `controls` list, and each control carries a `setting_name` field typed as a string or null. When it is a string, it holds the `name` of the entry in the organization's effective settings that the control reads. A null value means that the control reads no such entry. The single sign-on control, for instance, can appear with `"setting_name": "sso_enabled"`.